**Our config tool "unsets" deployment fields by sending null. Safe for everything?**

Not for `async_tools`. On a Claude Managed Agents scheduled deployment (beta), that field controls whether the deployment's sessions run with async tools, and a request that sends `null` for it gets a 400 error. Switching them off takes an explicit value:

```json
{ "async_tools": { "type": "disabled" } }
```

The `budget` field behaves differently: `"budget": null` is the supported way to remove the per-run spending cap. Your tool needs to treat these two fields separately.

Each session copies the `async_tools` value at the moment it starts. Disabling them therefore takes effect with the next run and leaves a session already in progress as it was.